After moving a browser extension's refactoring pipeline to Claude Opus 5, the team cleaned every "verify your work" sentence out of the prompt. Token use stayed higher than hoped. The remaining cause sits in the harness, the code that runs the model in a loop: a leftover stage, written for an older model, sends each finished change back with a separate request to verify it.

Such legacy scaffolding deserves the same treatment as the prompt lines. Claude Opus 5 verifies its own work without being told to, so separate verification steps added by a harness lead to over-verification just as explicit instructions do. The team removes the extra stage and lets the model's single run stand. For Claude Opus 5, taking out these added verification steps reduces wasted tokens with no loss in quality.